Watching Claude fill in a tool's arguments in real time is possible from a PHP stream loop, because tool input reaches the application piece by piece. For executing the tool, the parsed input from `MessageAccumulator` is the thing to use, after validation, since invalid JSON comes back empty. For a progress view, Anthropic's PHP SDK exposes each piece on an `InputJSONDelta`, and the value to print is `$event->delta->partialJSON`, with the last four letters in upper case.